**Refreshing a skill entry held by an MCP client**

When a Model Context Protocol (MCP) client already has a skill entry and wants a current copy, it can ask the server again by URI. The fresh entry arrives in `result.skill`, accompanied by `ttlMs`, `cacheScope`, and `resultType: "complete"`. Its shape matches the entries that `skills/list` produces. The Skills extension (`io.modelcontextprotocol/skills`) method that serves both this refresh and the initial retrieval of one entry is `skills/get`.